# Worked example: previewing a monorepo's frontend and API in Claude Desktop

A repository holds a web frontend in `apps/web` and an API server in `server`. The goal is to make both available to the preview in the Claude Desktop Code tab. A single `.claude/launch.json` handles this with two entries in `configurations`:

```json
{
  "version": "0.0.1",
  "configurations": [
    {
      "name": "frontend",
      "runtimeExecutable": "npm",
      "runtimeArgs": ["run", "dev"],
      "cwd": "apps/web",
      "port": 3000,
      "autoPort": true
    },
    {
      "name": "api",
      "runtimeExecutable": "npm",
      "runtimeArgs": ["run", "start"],
      "cwd": "server",
      "port": 8080,
      "env": { "NODE_ENV": "development" },
      "autoPort": false
    }
  ]
}
```

**Commands.** Both servers start through a package manager, so each entry pairs `runtimeExecutable` with `runtimeArgs`. The frontend's values combine into `npm run dev`, and the API's combine into `npm run start`.

**Directories.** Each entry carries its own `cwd`, a working directory relative to the project root.

**Port conflicts.** The `autoPort` field decides what happens when the preferred port is occupied. The frontend sets it to `true`, so Claude finds and uses a free port if 3000 is taken, which suits most dev servers. The API sets it to `false` and requires 8080 exactly, so a conflict makes Claude fail with an error. That setting is meant for servers tied to a specific port, such as for OAuth callbacks or CORS allowlists.

**Following the move.** The frontend should read its port from the `PORT` environment variable, where the assigned port arrives. Had its `runtimeArgs` included a `--port` or `-p` value, Claude would rewrite that value to the new port when moving the server.